Which beta header a Claude SDK attaches to Managed Agents memory store calls depends on its version. With CLI 1.16.0, C# 12.35.0, PHP 0.36.0, Ruby 1.55.0, Java 2.48.0, Go 1.56.0, TypeScript 0.110.0, or Python 0.116.0, those calls no longer use `managed-agents-2026-04-01`. Every memory store call from these releases carries `agent-memory-2026-07-22` instead.